**I pushed a fix twenty minutes ago, but the validation report in the Claude plugin portal still shows the same blocking error. Is it cached, or do I just wait longer?**

Waiting won't change it. A validation report in the Claude plugin directory's developer portal covers only the commit that validation read, so pushing a fix leaves the existing report as it was. To check your new commit, go to the **Source** step of the same submission form and select **Re-validate**. That produces a new report. Once the new report has no findings with the **Blocks** result, the ones that the report marks **Blocking**, you can continue through the form and submit the plugin.